**Running Claude Code against a Linux toolchain from Windows**

A Windows developer whose project targets Linux may want Claude to use Linux tools, Linux paths and the git installed in that Linux environment, not their Windows counterparts. Claude Code Desktop covers this by placing the whole session inside an installed WSL 2 distribution: the Claude Code process runs there, and so do its tools and git. This option, started from the Code tab, is called a WSL session.